Workspace-level 30-day retention is the route to Claude Opus 5.6 (`claude-opus-5-6`) when an organization's Legacy ZDR arrangement doesn't cover the model. Legacy ZDR is any zero data retention arrangement apart from Enterprise Frontier Safeguards ZDR. The organization enables 30-day retention for a workspace and calls the model from it. Because the setting affects the entire workspace, a workload that needs Legacy ZDR has to remain in a different workspace and use a model that doesn't require retention.